**Quality modifiers, with an example**

A quality modifier is wording attached to an instruction that asks for more quality and detail, and it can improve the output of current Claude models, including Claude 4.6 and later models and Claude Haiku 4.5. The bare version of a prompt reads:

```text
Create an analytics dashboard
```

The version with modifiers reads:

```text
Create an analytics dashboard. Include as many relevant features and interactions as possible. Go beyond the basics to create a fully-featured implementation.
```

Adding modifiers is one of the prompt changes to make when migrating from earlier Claude generations.